**Saying which Claude should answer**

Yusuf is a research assistant in a history department, scripting in Java to have Claude describe batches of transcribed letters. His supervisor asks exactly which Claude model the script uses, and Yusuf searches the client setup line in vain for a place to set it.

With the Anthropic SDK for Java, the library that calls the Claude API from Java applications, the model can be chosen on the request parameters. He passes a constant of the `Model` class, such as `Model.CLAUDE_OPUS_5_6`, to the `.model(...)` method of the `MessageCreateParams` builder:

```java
import com.anthropic.models.messages.MessageCreateParams;
import com.anthropic.models.messages.Model;

MessageCreateParams params = MessageCreateParams.builder()
    .maxTokens(1024L)
    .addUserMessage("Hello, Claude")
    .model(Model.CLAUDE_OPUS_5_6)
    .build();
```

The constant in that builder chain answers his supervisor's question. He sends the request with `client.messages().create(params)`.